The frontend-design skill is one of the examples in Anthropic's November 19, 2025 article "How to create Skills: Key steps, limitations, and examples." A skill is a set of custom instructions, written in a SKILL.md file, that extends Claude's capabilities for a task or domain. This one tells Claude to understand the context before coding and commit to a bold aesthetic direction. It names four things to consider: purpose (what problem the interface solves and who uses it), tone, constraints (technical requirements such as framework, performance and accessibility) and differentiation (the one thing someone will remember).